**Q: What's the feature called where Claude makes charts right in the conversation? And is it fully released?**

The Claude Help Center covers it under the name "Custom visuals in chat", so that's the phrase to search for when you want additional details. As for its status, it is in beta on Claude web and desktop.

The feature lets Claude build diagrams, charts, and interactive visuals directly in your conversation to assist with your understanding. They're generated using HTML and SVG, which means you can interact with them, ask follow-up questions, and have Claude adjust them. It isn't an image generator: Claude doesn't produce photos or illustrations the way image-generation tools do.